Claude Sonnet 3.5 and Claude Sonnet 3.7 are linked by one date, October 28, 2025. That day Anthropic retired both Sonnet 3.5 IDs, `claude-3-5-sonnet-20240620` and `claude-3-5-sonnet-20241022`, which had been deprecated on August 13, 2025. It also deprecated `claude-3-7-sonnet-20250219`, which was then retired on February 19, 2026. These dates apply to Anthropic-operated platforms, including the Claude API. The recommended replacement for all three IDs is `claude-sonnet-5-5`.